**The late-results message after Claude's turn ends**

A late-results message is a `user` message that carries only the outcomes of async tool calls on the Claude Messages API. Async calls are the ones first answered with a `tool_result` whose `status` is `"running"`. An application can send this kind of message once Claude has ended its turn and the slow work finishes. The application assembles it, and no person writes it. If Claude's next response includes a risky call, such as a payment, the message doesn't count as the user's approval of that call.